In a tabletop game-master bot, no combat outcome may be narrated without a dice roll. The developer makes the roll mandatory on the Claude API, leaves reasoning switched on, and gets a 400 error back.

The cause is forced tool use, meaning a `tool_choice` of `any` or `tool`. Its result depends on the thinking type:

| Thinking type | Result with `any` or `tool` |
| --- | --- |
| Extended thinking (deprecated) | 400 error |
| Adaptive thinking | Works, but the response begins with the call and holds no thinking block |

One exception overrides the second row: models that don't support forced tool use reject it on every request. The developer should check for both causes. Moving to adaptive thinking on a model that accepts forced tool use makes the roll happen, with no reasoning shown ahead of it.